# Reported results: Claude in finance, legal, product and customer teams

Anthropic's article "More ways to work with Claude: Sheets, Whiteboards, and Interactive Connectors" collects accounts of Claude in knowledge work. They are reports from Anthropic or from quoted customers, grouped here by function.

**Finance**
- A customer said its FP&A (financial planning and analysis) team used to spend about 10 hours every forecast cycle on slides, commentary and validation. Automating that assembly work in Claude brought it to under 30 minutes.
- At Anthropic, a long business update document for executives became an interactive page that the whole finance team updates with Claude.

**Legal**
- Anthropic reported that marketing reviews fell from three days to 24 hours. Its legal team, whose members don't write code, worked with Claude on a Slack-based review tool that automatically draws redlines from the team's playbook, so easy fixes happen before a lawyer reviews the draft.
- Contract turnaround at Gusto dropped from over a week to hours, according to Anthropic. One member of the commercial legal team spent a few hours building a tool that converts negotiated terms into signature-ready contracts, and that person still reviews anything negotiated.
- Accenture said Claude is helping it transform the way its legal teams work.

**Product management**
- Datadog said Claude has extended from coding to knowledge work. Its product managers go from an idea to a feature brief, PRD (product requirements document) and testable prototype much faster.

**Customer teams**
- Another customer said live dashboards in Claude draw on HubSpot to show its CSMs (customer success managers) what matters for each call and which customers to contact next. Follow-up emails are drafted within 30 minutes of a call ending.